A platform engineer at a grocery-delivery company keeps all infrastructure settings in scripts. He wants the URLs where Anthropic sends organization alerts to be created, changed, and removed the same way, without clicking through a dashboard.

The Admin API manages organization webhook endpoints, which are in beta on the Claude API. Each request needs the `anthropic-beta: webhooks-2026-10-07` header.

```
GET    /v1/organizations/webhooks                         list
POST   /v1/organizations/webhooks                         create
GET    /v1/organizations/webhooks/{webhook_endpoint_id}   get one
POST   /v1/organizations/webhooks/{webhook_endpoint_id}   update
DELETE /v1/organizations/webhooks/{webhook_endpoint_id}   delete
```

Updates use `POST` on the endpoint's own path, with its `wep_`-prefixed ID. Five fields can change: `url`, `name`, `description`, `enabled_events`, and `state`. When the company renames its alert host, the script can update `url` on the existing endpoint. An Admin API key can make all of these requests.